**`bootstrapUrl` and `bootstrapOidc` in an MDM profile**

`bootstrapUrl` is the key that points Claude Desktop at a bootstrap server, the organization-hosted HTTPS endpoint that returns each user's configuration as JSON. In an organization with MDM (mobile device management), the administrator deploys a profile that sets `bootstrapUrl` on each device. The profile also sets `bootstrapOidc` if the organization uses a separate identity provider.